**`create_a_whiteboard` and `create_a_whiteboard_by_script`**

`create_a_whiteboard` is the Zoom Whiteboard MCP tool that creates a whiteboard, and `create_a_whiteboard_by_script` is the one that creates a whiteboard using scripted content or structured input. Both belong to Zoom's MCP (Model Context Protocol) server for whiteboards. The Zoom plugin, a partner-built Claude plugin in Anthropic's knowledge-work-plugins repository, lists them as available on the Whiteboard MCP surface, and its guide says to validate the request schema of each before use.